In the Claude marketplace, a developer tier of Verified tells a user that Anthropic has verified the identity of the developer behind a plugin. Paste Team ApS (https://pasteapp.io) is one developer whose plugin carries this tier. The plugin in question, which bridges AI tools to Mac clipboard history and pinboards through a local MCP server, is Pasteapp.